# Start over and tell the maintainer

A third-party tool built on Claude suddenly refuses to continue a long chat, and you have no access to its code. Two actions are yours to take: open a fresh conversation, and report the problem to whoever maintains the tool. The history of the stuck chat still holds what the tool changed, so repeating the request won't get through. This advice applies when the message says a `thinking` block "is bound to a different conversation".